**A resource's MIME type gets refused as message content. Dead end?**

*TypeScript, Anthropic SDK. One resource on my Model Context Protocol (MCP) server has a MIME type the Claude API doesn't support, so `mcpResourceToContent()` throws `UnsupportedMCPValueError`. Any other way to convert it?*

There is a second converter, `mcpResourceToFile()`, and it accepts any MIME type. Its result is passed to `anthropic.files.upload()` rather than placed in a message's content:

```typescript
import { mcpResourceToFile } from "@anthropic-ai/sdk/helpers/beta/mcp";

const fileResource = await mcpClient.readResource({ uri: "file:///path/to/data.json" });
await anthropic.files.upload({ file: mcpResourceToFile(fileResource) });
```

Here `mcpClient` is your connected MCP client and `anthropic` is the Anthropic client. Both converters are beta helpers from the same module, and both take the return value of `readResource()`.